Tomasz builds a storefront and starts it every morning by typing `npm run dev` in a separate terminal. He wants Claude to start it for him so the running app shows up beside the chat.

The Code tab of the Claude Desktop app does this through preview servers, which are configured in `.claude/launch.json`. For a dev server that starts through a package manager, the entry needs two fields. `runtimeExecutable` names the command, and `runtimeArgs` lists the arguments passed to it:

```json
{
  "version": "0.0.1",
  "configurations": [
    {
      "name": "my-app",
      "runtimeExecutable": "npm",
      "runtimeArgs": ["run", "dev"],
      "port": 3000
    }
  ]
}
```

With `"runtimeExecutable": "npm"` and `"runtimeArgs": ["run", "dev"]`, Claude runs `npm run dev`, the same command that Tomasz used to type by hand.